**Q: We already use OpenTelemetry. Can I get Claude calls into our traces, and what's the difference between the two tracing options?**

Yes. OpenTelemetry support on Claude Platform traces Messages API requests, tool uses and Managed Agents sessions. The two options differ in who produces the spans and what they cover.

API tracing has the Claude API send spans to your observability platform, for each model request and each tool use that the API runs.

SDK tracing has the Anthropic SDK emit spans inside your application, for each request it sends and each tool that its tool runner runs.

For work that the API executes, look to API tracing. For what happens in your own process through the SDK, look to SDK tracing.